**Two customers say they're approved, but my report shows no status for anyone**

*Asked by an ops engineer:* Our end customers apply to Anthropic for zero data retention (ZDR). My nightly report pulls user profiles from the Claude API, and the approval column is blank for every row. Did the approvals vanish?

*Answer:* A column that is blank for everyone points to how you make the call. There are two avoidable causes. The user profiles list call doesn't return the status, so a report built on it never has the value. Also, some betas whose names start with `user-profiles-` leave the status out. Retrieve each user profile by its ID, send no `user-profiles-` beta, and read `programs.efs.features.data_retention_exemption.status` in the response.